**`agent_id`, `session_id`, and the other dimensions left empty on AWS**

`agent_id`, `environment_id`, `deployment_id`, and `session_id` are the Claude Managed Agents dimensions of the beta Usage and Cost Analytics API, fields by which usage and cost can be broken down. On Claude Platform on AWS, all four are `null` on every row. Three other dimensions behave the same way on that platform: `user_profile_id`, `claude_tag_category`, and `claude_tag_user_id`. The usage and cost endpoints themselves remain available on AWS.